The `tabular-review` skill in Anthropic's claude-for-legal corporate-legal plugin states the limit of its own role: "This is not a tool that lets you skip reading; it's a tool that makes reading faster." The skill builds a grid of data points from a batch of documents, and the lawyer still reads those documents. Its list of things it does not do says it tells the lawyer where to look and does not replace reading.